**Gateway won't boot after I added a `service.name` label. Tried `Service.Name`, same result. Why?**

`service.name` is a reserved name, and reserved names are rejected in any letter case, so capitalizing it doesn't help. The Claude apps gateway refuses to start when a label under `telemetry.resource_attributes` in `gateway.yaml` breaks a rule, and the startup error names the offending label.

The reserved names are:

- Anything that starts with `user.`, `enduser.`, or `identity.`
- `service.name` and `service.version`
- `claude.deployment_mode`
- `host.arch`
- `os.type`, `os.version`, and `wsl.version`

Pick a name outside that list. `service.namespace` and `deployment.environment.name` both work as labels. Setting these labels at all requires Claude Code v2.1.281 or later on every gateway replica.